# Measured effects of four adjustments to Claude Fable 5.2 agents

Anthropic tested several prompt and harness changes on Claude Fable 5.2, each on a particular kind of task. A harness is the program that runs the model's tool calls.

| Adjustment | Test setting | Result |
|---|---|---|
| Harness reminder after silent steps | Multi-turn coding tasks | Longest silent stretch roughly halved, with no noticeable rise in tokens or time |
| Opening and recap text | Coding tasks | A message before the first tool call in every run, with output tokens per task up roughly 20 percent |
| One-line update sentence | Workflow automation tasks | Most long silent stretches cut |
| Longer subagent description focused on cost | `high` effort | Roughly half as many subagents as a shorter version |

The reminder is a turn-scoped system message (beta) that the harness appends after tool results. It requires a platform with mid-conversation system messages.

The opening and recap text belongs in the system prompt:

```text
Before you start, say in a line what you're about to do; brief updates while you work help the user follow along. Close with a short recap that stands on its own (what you found, what you did, and what's next), so a reader who only sees the last message has the full picture.
```

The update sentence replaces the reminder when the harness can't add it or the platform lacks mid-conversation system messages:

```text
Every few tool calls, give the user a one-line update on where things stand.
```

The last row applies when the model starts more subagents (helpers that receive delegated work) than the tasks need. A new tool description states what a subagent adds to session cost, when delegation is and isn't worthwhile, and how to brief one. Test any such change.